To add a new version to a skill, or to list the versions a skill has, the Anthropic Python SDK uses the path `/v1/skills/{skill_id}/versions`. A POST there produces a `SkillVersion`, and a GET produces a page typed `SyncPageCursor[SkillVersion]`. The skill's ID leads the argument list in both cases. The matching methods are `create` and `list` on the nested resource `client.skills.versions`.

```python
versions = client.skills.versions
new_version = versions.create(skill_id, **params)  # POST
version_page = versions.list(skill_id, **params)   # GET
```